**The outbound range 153.61.208.0/20 and its two parts**

`153.61.208.0/20` is one of the two IPv4 ranges from which Anthropic sends requests to your systems. It is made up of two smaller ranges:

```text
153.61.208.0/21
153.61.216.0/21
```

One firewall rule for the `/20` covers both of them. Anthropic's other outbound range, `160.79.104.0/21`, is separate, and a rule for it alone leaves the two smaller ranges uncovered.